If a service in Claude Science (beta) calls for an API key but your organization doesn't permit keys for plugins, the change has to come from an Owner. Send the Owner to **Organization settings > Capabilities**, at claude.ai/admin-settings/capabilities, and ask them to switch on the toggle labeled **API keys for plugins**.